**We keep an offline copy of the CA and tokens for our Claude Enterprise MCP tunnel. During removal, when do the live credentials go and when does the backup go?**

The live credentials go last, once the tunnel has been archived. Delete them on every install, using each install's own cluster context, name and directory: the Kubernetes Secrets on Helm, the `data/` directory on Docker Compose. The purpose is to keep a new install from using the same certificate authority (CA) again.

Your offline copy has its own condition. Delete any backup of these credentials when no install uses the CA anymore.